**`managedMcpServers` in Claude Code versus Claude Desktop**

`managedMcpServers` is the name of a managed setting in both Claude Code and Claude Desktop, but the two formats differ. In Claude Code (v2.1.259 or later) the value is an object keyed by MCP server name. In Claude Desktop the value is an array whose entries have a different shape. Neither should be copied into the other. Given the array form, Claude Code does not load it and records a notice instead.